On Claude Opus 4.5, a tool that checks knitting patterns for stitch-count mistakes needs the model to reason before answering. The developer's first attempt, `"adaptive"`, came back as a 400 error.

Opus 4.5 thinks through extended thinking, in which Claude works against a token budget. Set `type` to `"enabled"` in the Messages API request and include `budget_tokens`, which is required:

```json
{
  "model": "claude-opus-4-5-20251101",
  "thinking": {"type": "enabled", "budget_tokens": 6000}
}
```

Extended thinking is deprecated and has a short support list: Claude Mythos Preview, Opus 4.5, Haiku 4.5, and, marked deprecated, Opus 4.6 and Sonnet 4.6. Moving the tool to Opus 4.7, Opus 4.8, Opus 5, Opus 5.5, Opus 5.6, Sonnet 5, Sonnet 5.5, Sonnet 5.6, Haiku 5.5, or Fable or Mythos 5, 5.1 or 5.2 turns this setting into a 400 error.